**What is Grab actually using Claude for? I only know Grab as an app.**

Grab uses Claude, Anthropic's AI model, to power its Merchant AI Assistant, a tool for the businesses that sell through Grab. Anthropic's Claude Platform customer case study calls Grab Southeast Asia's leading super-app and says the Assistant serves millions of merchant partners, a group that includes both businesses and everyday entrepreneurs. The stated aim is to democratize business consulting: these merchants get the sort of expert business guidance that has traditionally been available only to large enterprises.